The Morning Consult listing in the Claude Marketplace states that every answer from the plugin is grounded in real survey data. It adds that sample sizes and methodology come included with those answers. By the listing's account, this helps teams make faster decisions and get more value from the data and research that they already trust.